Custom tooling is one case where a developer may still need Zoom's deprecated OpenAPI spec. For that case the partner-built Zoom plugin for Claude gives three steps in its OpenAPI reference in anthropics/knowledge-work-plugins: download the v2 spec as `zoom-api-v2.json`, install the generator globally, and generate a client into `./zoom-client-python` (Python) or `./zoom-client` (TypeScript). The generating is done by `openapi-generator-cli`.

```bash
# Download Zoom API v2 spec
curl -o zoom-api-v2.json \
  https://raw.githubusercontent.com/zoom/api/442998230a148f403c3d1de1fe7aa54937354fa9/openapi.v2.json

npm install @openapitools/openapi-generator-cli -g

# Python client
openapi-generator-cli generate \
  -i zoom-api-v2.json \
  -g python \
  -o ./zoom-client-python

# TypeScript client
openapi-generator-cli generate \
  -i zoom-api-v2.json \
  -g typescript-fetch \
  -o ./zoom-client
```